**`self_hosted` egress: your firewall decides, with two exceptions**

`self_hosted` is the Claude Managed Agents (beta) environment type that hands container lifecycle, hardening and networking to the developer.

```python
environment = client.beta.environments.create(
    name="self-hosted", config={"type": "self_hosted"}
)
```

After this Python call, it is up to you to run the container as non-root, make the rootfs read-only and drop capabilities. Sandbox egress equals whatever your VPC or firewall permits. `web_search` and `web_fetch` fall outside that, because they run on Anthropic's servers in both environment types. Turn them off, or restrict each tool with `allowed_domains` / `blocked_domains`.